**We deny `aws-external-anthropic:Delete*` across the board on Claude Platform on AWS. That keeps people from getting rid of agents, doesn't it?**

That deny leaves archiving open. Agents on Claude Platform on AWS cannot be hard-deleted; archiving is what the API supports, through `POST /v1/agents/{id}/archive`. The IAM action for that route is `ArchiveAgent`, whose name starts with `Archive` and so falls outside your `Delete*` pattern.

Deny `ArchiveAgent` if archiving is what you want to prevent. If the goal is broader and no write route under `/v1/agents` should be reachable, three actions need a deny:

```text
aws-external-anthropic:CreateAgent
aws-external-anthropic:UpdateAgent
aws-external-anthropic:ArchiveAgent
```